**Our internal artifact mirror wants group, artifact and version before it will host a library. What do I enter for the Claude API's Java library?**

Enter `com.anthropic` as the group ID, `anthropic-java` as the artifact ID, and `3.27.0` as the version. Those coordinates identify the Anthropic Java SDK, the library that Java applications use to reach the Claude API. Once the mirror hosts it, Gradle projects declare it on one line:

```kotlin
implementation("com.anthropic:anthropic-java:3.27.0")
```

Maven projects use the same three values in a dependency element:

```xml
<dependency>
    <groupId>com.anthropic</groupId>
    <artifactId>anthropic-java</artifactId>
    <version>3.27.0</version>
</dependency>
```

The library needs Java 8 or later.